# Code review: swapping tools in the middle of a tool runner run

**Change under review.** A TypeScript agent on Claude Sonnet 5.6 uses the beta tool runner in `@anthropic-ai/sdk` 1.2.0. After a planning phase, it replaces the tool list on the running runner and keeps going.

**Comment 1: this runner is on a message thread.** A message thread is a beta Messages API feature that keeps the conversation on the server for a short time. SDK releases that ship the thread helper make the beta tool runner use one by default wherever the platform supports threads. On a thread, `system` and `tools` stay fixed from turn to turn, so the swap can't be made on this runner as written.

**Comment 2: pick one of two fixes.** Either build a new runner, which opens a new thread, at the point where the tools change, or disable the thread when the runner is created:

```
toolRunner({ ..., thread: false })   // TypeScript
tool_runner(..., thread=False)       // Python equivalent
```

**Comment 3: handle the earlier reasoning.** The plan is to carry the conversation past the swap. On Claude Sonnet 5.6, as on Claude Opus 5.6, changing `system` or `tools` invalidates the `thinking` and `redacted_thinking` blocks from earlier turns, and the request can return a 400. Strip all of those blocks from the conversation before sending it.

**Comment 4: no fallback code is needed for refused threads.** The runner's thread uses `continue_unthreaded`. If the API answers with `thread_unsupported_request`, the runner sends that turn again without `thread` and leaves the field off every turn that follows.